The "Want more Claude?" card in the Settings of Claude for Android is the usual starting point for upgrading to Claude Pro. The user taps "Upgrade" on the card and then taps "Pro." There is one exception: Settings may show a "Claude Pro" card instead, and in that case the user taps its button that starts with "Get Pro plan."